Midway through a session, a home-renovation estimator learns from a tool call that the customer's house is a listed historic building. From then on Claude should suggest only traditional materials. The developer's first idea is to rewrite the system prompt.

With the Claude API's SDK tool runner (beta), the supported route leaves the original prompt alone. On models that support mid-conversation system messages and tool changes, the code takes over the message history, meaning that it supplies the messages itself, and appends a system message after the turn's tool results.

Editing the already-sent system prompt can fail in two ways. A message thread, which the runner uses by default where threads are available, doesn't allow it. On models with preserved thinking, the edit invalidates later thinking blocks, and the next request can get a 400 error.